Andrew Qu, Vercel's Chief of Software and builder of the skills.sh registry of agent skills, told Anthropic that some of his favorite skills came from a marketer. This author had never written a line of code until he got his hands on Claude Code. He then wrote a skill covering everything he knows about marketing: SEO, audits, backlinks, and when to look for what. By Qu's account, the marketer had a couple of skills in the top 100 on skills.sh and was one of the few authors who isn't a developer-tools or framework person.